Filling in a web form or reading through several sites can be part of a task handed to Claude Cowork. Which browser does the clicking and typing depends on the setup. People who already use Claude in Chrome see Claude act in their own browser, while other desktop users get the browser that comes inside the Claude Desktop app and requires no installation. Either way, Settings > Cowork is where the preference can be switched at any time. This Cowork capability is called browser actions.